Picture a session that a selected agent ran five weeks ago in self-hosted Claude Managed Agents. It falls outside the 28-day window, so it isn't reviewed for risky acts. Sessions from unselected agents are left out as well, and very large sessions are skipped. The process with these limits is the risk detection check, which first starts as an administrator switches the feature on, then repeats daily by default, never with two running together.